RAG stands for Retrieval Augmented Generation. In the Claude Cookbook guide "Text to SQL with Claude" (published September 23, 2024, using `claude-sonnet-5-5`), RAG is the technique applied to more complex database systems and schemas. Self-improvement is a separate technique in the same guide, and it means iterating on the SQL queries that Claude outputs. Each has its own part of the guide: "Implementing RAG for Complex Database Schemas" and "Implementing Query Self-Improvement".